**What is in a default workspace settings update?**

*Got a `default_workspace_settings` entry. What fields should I expect?*

One field is defined on the value object: `enable_api_keys`, an optional boolean whose default is `true`. The entry means that the organization's default workspace setting was changed. It appears in the `updates` array of a `ClaudeOrganizationSettingsUpdated` activity, returned by Anthropic's Compliance API at `GET /v1/compliance/activities`.

Both `current_value` (after the change) and `previous_value` (before it) are optional, and each is either an object or null. The boolean sits inside that object, so read `current_value.enable_api_keys` and don't treat `current_value` itself as true or false.

```json
{
  "type": "default_workspace_settings",
  "current_value": { "enable_api_keys": false },
  "previous_value": { "enable_api_keys": true }
}
```